**Who decides how much Claude Opus 5 and Claude Sonnet 5 reason**

Send Claude Opus 5 or Claude Sonnet 5 a quick factual question on Amazon Bedrock and the reply often arrives fast. Send the same model a hard, multi-step problem and it spends longer reasoning. The model makes that allocation itself for every request, and no token budget needs to be set or tuned by the developer. This behavior is called adaptive thinking. It is how thinking runs on current Claude models like these two, and it is active by default.